**Q: Does it matter whether the Claude Desktop policy that restricts Claude Console organizations goes in HKLM or HKCU?**

It does. The restriction comes from setting `enforceConsoleSignInOrgList` to `true`, which makes Claude Desktop 5.11492.0 or later refuse Claude Console sign-ins to organizations that `forceLoginOrgUUID` leaves out. On Windows, deliver the whole profile as machine policy (`HKLM`). A user who can write user policy (`HKCU`) can lift a limit that is delivered there.

On macOS, deliver the whole profile as a machine profile. On either system, keep both keys in the same managed profile, because the app reads `enforceConsoleSignInOrgList` from that profile alone.